A beekeeping supply wholesaler keeps a home-made queue table and a pool of goroutines that feed product questions to Claude overnight, so that an FAQ is ready the next day. The developer is tired of maintaining the queue and wants to hand over the whole pile at once.

The Message Batches API does that: it takes many Messages API requests together and processes them asynchronously. Over HTTP the endpoint is `POST /v1/messages/batches`. In the Go SDK, the same API is the `client.Messages.Batches` service:

```go
batch, err := client.Messages.Batches.New(ctx, anthropic.MessageBatchNewParams{
    Requests: requests, // []anthropic.MessageBatchNewParamsRequest
})
if err != nil {
    log.Fatal(err)
}
```

That service also has `Get`, for checking progress, and `ResultsStreaming`, for reading the answers once processing has ended. Batch requests cost 50% of standard prices. A batch that needs a beta feature goes through `client.Beta.Messages.Batches` instead.